**Q: Custom header mirroring in MCP: which request types?**

Only `tools/call`. SEP-2243 (created 2026-02-04, Final), the Model Context Protocol proposal for HTTP headers on the Streamable HTTP transport, defines `x-mcp-header`, an annotation that causes a parameter's value to be mirrored into a custom HTTP header. It is a JSON Schema extension keyword, and tools are the only MCP primitive with an `inputSchema` that supports such keywords. The restriction concerns custom headers only. The standard `Mcp-Method` header is required for all requests and notifications, and `Mcp-Name` is required for `tools/call`, `resources/read` and `prompts/get`. This reflects the design as accepted; later protocol changes appear in the current MCP specification and its changelog.